Stray text in the results that a script parses from `claude -p` can come from a corporate launcher that prints before it hands over to Claude Code, since the launcher's standard output goes to the same reader. Early printing also affects failure reports: when a session dies before initializing, whatever appeared ahead of `exec` is given as the cause of the crash. For both reasons, a `CLAUDE_CODE_PROCESS_WRAPPER` launcher has to stay silent on the terminal and on standard output until Claude Code is running. The variable works in v2.1.208 or later, except on Windows.